While chasing a run of rejected plates, a document control clerk notices that the print taped to the machine is Rev A and the library holds Rev C. Her first instinct is to swap the copy and say nothing. The ncr-writeup skill in Anthropic's Claude for Manufacturing plugin uses this very pairing as its example and reaches the opposite conclusion: the discrepancy is probably the finding, and it belongs in the nonconformance report (NCR).

The skill's reasoning is that two revisions of a print in circulation is a genuine root cause, and it calls this one of the most common root causes in the industry. It says such a mismatch "is not a nuisance to resolve quietly." Claude would therefore write the Rev A and Rev C mismatch into the NCR for the plates.